`workspaceVmEdrPackagePath` is a Claude Desktop managed configuration key that has to be set for the app to send EDR install records, its reports on installing an endpoint detection and response sensor in Claude's virtual machine (VM). Before Claude Desktop 19.28495.0 the key was named `coworkEDRIntegration`. No record is sent if the key isn't set or if its name is misspelled in the managed configuration. A VM that fails to start produces no record either.